# Timeline of a Zoom App's First Install

This is the order of events in web-based OAuth, the flow that the Zoom Apps SDK OAuth reference in the Zoom plugin for Claude gives for a Zoom App's initial install. It relies on PKCE (Proof Key for Code Exchange), in which the server keeps a secret verifier and sends a challenge derived from it.

**1. The click.** A user clicks "Add" in the Marketplace.

**2. The authorization request.** The user is sent to `GET https://zoom.us/oauth/authorize`. The query carries `client_id`, `response_type=code`, `redirect_uri`, `code_challenge`, `code_challenge_method=S256` and a random `state`.

**3. The return trip.** Once the user authorizes, Zoom redirects to the app's redirect URI with two values attached, in the form `YOUR_REDIRECT_URI?code=AUTH_CODE&state=STATE`.

**4. The check.** The backend validates `state` before doing anything with the code.

**5. The exchange.** The backend trades the authorization code for tokens, and the PKCE verifier is sent at this point:

```
POST https://zoom.us/oauth/token

Headers:
  Authorization: Basic base64(CLIENT_ID:CLIENT_SECRET)

Parameters:
  grant_type=authorization_code
  code=AUTH_CODE
  redirect_uri=YOUR_REDIRECT_URI
  code_verifier=PKCE_VERIFIER
```

**6. The tokens.** Zoom answers with five fields:

```json
{
  "access_token": "...",
  "token_type": "bearer",
  "refresh_token": "...",
  "expires_in": 3600,
  "scope": "zoomapp:inmeeting"
}
```

The `expires_in` value of 3600 is in seconds.

**7. The deeplink.** A deeplink is a URL that opens the app in the Zoom client. The backend requests one with `POST https://api.zoom.us/v2/zoomapp/deeplink`, the body `{ action: '' }` and the new access token in an `Authorization: Bearer` header.

**8. The handoff.** The backend redirects the user to the returned `deeplink` URL, which brings them into the Zoom client.